Must a cost review of a Claude API application always recommend something? No. When monthly spend is small, the reviewer can size caching, batching, input hygiene and effort or model changes and find that none would repay the paid test runs and engineering time needed to confirm it. The honest deliverable in that case is an empty shortlist, stated as "nothing here is worth changing." That statement is a successful finding from a completed review, and it should be reported directly.